# Troubleshooting: input tokens dominate a Claude API agent's bill

**Symptom.** An agent loop on the Claude API spends heavily on input.

**Check 1: is prompt caching working?** In agent loops, most input tokens should be cache reads. Look at the response's `usage` object. If `cache_read_input_tokens` is small beside `input_tokens` plus `cache_creation_input_tokens`, confirm that caching is engaged and that the prompt prefix stays the same between requests. Caching is the first lever to try. In Anthropic's tests it took 83% to 86% off a small triage agent's cost and divided a research agent's cost by 4.8 to 7.2, with faster responses and no quality cost.

**Check 2: do turns often follow a pause?** The default cache duration is 5 minutes, and a 1-hour duration is available. When 1 turn in 10 came after a pause, the default cost 54% more than the 1-hour duration. At 1 turn in 20, the costs were about equal. Switching has no effect on quality.

**Check 3: is the context carrying unneeded tokens?** Trimming input removed another 21% to 26% from the small triage agent's bill, with neutral latency. Tool definitions are one place to look. Tool search saved 45% when 500 definitions were attached, and deferring a GitHub MCP server's toolset saved 20%. There is no quality cost for tools the task never needs.

**Check 4: does the agent work on data files?** Handle them through code execution. On a data task of 25 questions, measured with prompt caching off, this cut cost by 92% and ran faster. Correct answers rose from 7 to 25 of 25.